Looking for inspiration, adapting something that already exists, starting fresh and keeping work organized are all handled in one part of the Claude app. There a user can look through curated examples, customize an existing creation in minutes, build a new one from scratch through simple conversation, and keep everything together in one place. Anthropic calls this area the artifacts space.